**Ran `gh auth logout`, yet Claude still reads my repos. Bug?**

That's expected. When the local GitHub connector in Claude Desktop on third-party inference uses your GitHub CLI sign-in (version 20.10192.0 or later, with no `clientId` in the connector's entry), it reads the token from GitHub CLI at the moment the connector starts. A connector that is already running keeps its access after `gh auth logout`. Two actions end that access: clicking **Disconnect** for the GitHub connector, or quitting Claude Desktop. If you want Claude cut off right away, do one of them in addition to logging out of `gh`.